**Q: A colleague mentioned that Anthropic suggests some kind of recurring meeting where AI pilot teams share their work. What is it, and what goes on the agenda?**

A: Anthropic's Enterprise AI Transformation Guide suggests a monthly "AI Showcase," a session where pilot teams highlight their projects. It is the guide's example of a structured opportunity for cross-functional learning that speeds the transfer of insights across an organization. According to the guide, these sessions should include three things: live demonstrations of AI capabilities, before-and-after comparisons of work processes, and open discussion about the challenges teams encountered and the solutions they discovered.